If two updates are sent for the same Claude Tag Bundle's GitHub repositories, the later one prevails over the earlier one. For example, when two requests each send a different read-only list for one Bundle, the later request is the one that wins. This ordering rule applies to Update Bundle Repositories, the beta organization endpoint of the Claude API that replaces the repositories to which a Bundle gives Claude write or read-only access.